**If the text Claude wants replaced shows up several times in a file, should my `str_replace` code just change every occurrence?**

No. For the Claude API's text editor tool (`str_replace_based_edit_tool`), make sure each `str_replace` matches exactly one location, which avoids edits to places that weren't meant to change. Count the matches for `old_str`, the exact text to replace, and apply `new_str` only when the count is one. With several matches, return an error asking for more context:

```json
{
  "type": "tool_result",
  "tool_use_id": "toolu_01A09q90qw90lq917835lq9",
  "content": "Error: Found 3 matches for replacement text. Please provide more context to make a unique match.",
  "is_error": true
}
```

Zero matches also calls for an error, such as `Error: No match found for replacement. Please check your text and try again.` A single match can be confirmed with `Successfully replaced text at exactly one location.`